`deletion_protection` is an optional Boolean on the Anthropic Terraform provider's `anthropic_beta_memory_store` resource, and it defaults to `true`. While it is `true`, Terraform refuses to destroy or replace the memory store (a container for agent memories), since either action deletes the store. To destroy or replace it, set the argument to `false` and apply that change first.

```terraform
resource "anthropic_beta_memory_store" "example_beta_memory_store" {
  name                = "team-runbooks"
  deletion_protection = false
}
```